**My Client ID Metadata Document registers `/callback` as the redirect path, but the MCP Inspector web client uses `/oauth/callback`. Do I have to edit my registration?**

No, you can change the path on the Inspector's side, provided your registration lists a path on the same origin. In the MCP Inspector web client, go to **Client Settings → OAuth Redirect → Callback path** and enter `/callback`. From then on the web client both sends and listens on `<origin><path>`, so with the default origin that becomes `http://127.0.0.1:6274/callback`. The setting is stored as `oauthCallbackPath` in `client.json`. Only the path is adjustable here, since the origin always follows the address where you opened the Inspector, and some paths, such as `/` or anything starting with `/api`, are not allowed.